**Comparison: what the regulatory-legal interview collects and what uses it**

The `/regulatory-legal:cold-start-interview` skill configures the regulatory-legal plugin from Anthropic's claude-for-legal GitHub repository. Its later stages each gather a different input.

| Stage | Time | Input collected | What depends on it |
|---|---|---|---|
| Part 2: Materiality | 3-4 min | The materiality threshold | `/regulatory-legal:reg-feed-watcher` and the `reg-change-monitor` agent |
| Part 3: The policy library | 2-3 min | An index of policies and their owners | `/regulatory-legal:policy-diff` and `/regulatory-legal:gaps` |
| Part 4: Feed sources | 2-3 min | Free feeds, any paid subscriptions, and comment-tracking preferences | The comment-tracking step feeds `/regulatory-legal:comments` |

Part 2 is the one the skill calls "the key question." The threshold filters each new development into an immediate alert, the weekly digest or nothing, and a poorly calibrated one yields noisy digests that the user stops reading.

Where Part 2 governs when the user hears about a change, Part 3 governs what the change is measured against. Each incoming regulatory change is diffed against the indexed library to identify the policies affected and their owners.

Part 4 separates the baseline from the optional. Every team gets monitoring through free feeds, whatever it subscribes to, and these are sufficient to proceed. A paid regulatory feed or CourtListener trackers, if present, sit on top as enrichment.

Comment tracking closes Part 4. Deadlines for proposed rules (NPRMs) from regulators on the user's watchlist are logged automatically, and the comment-period calendar surfaces decisions when a window opens. Only if the user wants those rules flagged for a file-or-not decision is the comment-tracker enabled, with a default owner for comment decisions written to the config.